**How a lower cache-read price raises the saving**

Identical token counts from three 40-request Claude Sonnet 5.5 triage sessions yield an 82% saving at the launch cache-read price of $0.20 USD per million tokens, and 86% at the list prices of October 12, 2026. The cheaper reads explain why the figure tops the 83% measured on Claude Sonnet 5. In dollars, $3.70 USD with all input at the input price fell 7.3-fold to an average of $0.51 USD. The feature responsible is Claude API prompt caching, at the 5-minute duration with no pauses.